**Basing trust on where an MCP server came from**

A host application using the TypeScript Claude Agent SDK can decide how far to trust a Model Context Protocol (MCP) server by testing whether the server's source equals `"sdk"`. Version 0.3.274 added fields for this purpose in three places. Server status rows gained `source`, tool hook inputs gained the snake_case `mcp_server`, and the options passed to `canUseTool` gained the camelCase `mcpServer`, with this shape:

```ts
mcpServer: {name, source}
```